**Once a multiagent session finishes, its transcript is discarded like a stateless request, right?**

No. Sessions in Claude Managed Agents (beta) are stateful resources, and a transcript stays until you delete it. Multiagent orchestration, where one agent coordinates others in a session, is not eligible for zero data retention (ZDR). The single exception is self-hosted Managed Agents under Legacy ZDR. The feature isn't eligible for HIPAA either, and that status extends to every Managed Agents sub-feature. These data-handling terms cover three endpoints: `/v1/agents`, `/v1/sessions`, and `/v1/environments`. If you want a finished session's transcript gone, deleting it is your step to take.